Pub quiz nights depend on an app that requests question rounds from Claude Sonnet 5.6, always with one unchanged JSON schema. The developer warms it up with a request each afternoon and assumes the setup work is finished for the day. During a busy evening, some requests start slowly and a few return 429 or 529.

The warm-up relies on real behaviour: with structured outputs (`output_config.format`) on the Claude API, a new schema has a compilation cost on first use, and later requests with the same schema use a 24-hour cache. It is no guarantee on these models, though. Claude Opus 5.6 and Claude Sonnet 5.6 can compile the same JSON output schema again on a later request, and compiling often can return a 429 or 529. The app should tolerate a slower response and handle both status codes even with a fixed schema.